**The `GET`, edit, `POST` sequence for session tools**

The `GET`, edit, `POST` sequence preserves existing entries when `tools` or `mcp_servers` are changed on a Claude Managed Agents session (beta). First `GET` the session, next modify the array so that it holds both the old entries and the new or altered one, and finally `POST` it back. The sequence matters because the API performs no merge: whatever array is provided becomes the entire new value, and an entry absent from it is gone from the session. The update also requires an `idle` session without an open workflow run.